**Q: What is the ServiceNow thing in the Claude marketplace actually for?**

It is a connector for triggering, automating and orchestrating enterprise workflows in ServiceNow from inside Claude. The Claude marketplace listing sums it up as "Trigger, automate, and orchestrate enterprise workflows." The link between the two products runs through ServiceNow Action Fabric, which the listing names as the route by which you connect to ServiceNow directly in Claude. You add it from the listing page with the "Add to Claude" button. The workflows it runs are described as governed and cross-departmental, and they stay within the permissions you already hold in ServiceNow.